**My understanding is that for the IRR in an LBO, Claude's lbo-model skill wants the investment as a negative cash flow and proceeds as positive. Correct?**

Yes. The returns section of the verification checklist in Anthropic's lbo-model skill (model-builder plugin, financial-services repository) checks exactly that: negative for the investment, positive for proceeds. It also verifies that exit/terminal values are calculated correctly and that the IRR and MOIC formulas reference complete ranges. MOIC here is Total Proceeds / Total Investment.

The skill's table of common errors names wrong signs or incomplete ranges as what goes wrong in IRR/return errors. Its fix is to check the cash flow signs and make sure the formula covers all periods.